For a year, an architecture firm's tooling developer has treated leftover disks as a free archive. Agents render floor-plan variants, the sessions get deleted, and the renders remain on volumes in the Kubernetes cluster. An upgrade is scheduled for Friday.

That archive is at risk. In self-hosted Claude Managed Agents, each session has a volume for `/workspace`, and some earlier releases keep the volumes of deleted sessions. Upgrading from one of those releases permanently deletes those volumes. Any renders the firm still needs must be copied out first, before the upgrade starts.

The habit also stops working afterward. In the current behavior, deleting a session frees its volume, usually within 20 minutes, so files worth keeping should be copied elsewhere before each session is deleted.